**We tell the executor up front to hold back on advisor calls. Surely a later reminder just balances that out?**

It doesn't; the two instructions conflict. With the advisor tool on the Claude API (beta, header `advisor-tool-2026-03-01`), the mid-conversation nudge is a user message asking the executor model to consult the advisor model before committing to an approach. Restraint language in the system prompt, for example "reserve the advisor for genuine uncertainty", asks for the opposite. When your system prompt contains wording of that kind, skip the nudge entirely. In your agent loop, that means leaving out the step that appends the reminder after the tool results.